**How to stop storing Claude chats and projects indefinitely**

To replace indefinite storage with a time limit, start by signing in with an Owner account on the Claude Enterprise plan. Next, choose how long data should be kept, which must be at least 30 days, and then save. Review the value first, because the save permanently removes whatever lies outside it right away. The value configured through this procedure is the organization's custom retention period.